Claude Cowork's availability depends on both the plan and the platform. On desktop, Cowork is offered on all paid plans, meaning Pro, Max, Ultra, Team, and Enterprise. On web and mobile, it is offered on Pro, Max, Ultra, and Team plans, and the Team version there is in beta. Enterprise plans get Cowork on web and mobile only when an owner enables it.